To keep each semester's case handoff memos together, Claude for Law School Clinics (the legal-clinic plugin in Anthropic's claude-for-legal repository) gives every semester its own folder under `handoffs/`. Handoffs for spring 2026 go in `2026-spring`, those for summer 2026 in `2026-summer`, and those for fall 2026 in `2026-fall`. All three names follow one convention, which puts the year first and the term second: `[year]-[spring|summer|fall]`.